Natoma, according to its Claude marketplace listing, connects Claude to an organization's internal tools, enterprise apps and data. The listing gives the connection two uses: searching knowledge and taking real-world actions. It names three example actions, which are updating CRMs (customer relationship management systems), approving PRs (pull requests) and resolving IT tickets. All of this, the listing says, is done from a single interface.